For a feedback classifier that must return schema-matching JSON from a Claude 5-generation Opus, Sonnet or Haiku model, seven choices exist on Claude Platform. `claude-haiku-5-5` is the Haiku option. Sonnet users can pick `claude-sonnet-5-6`, `claude-sonnet-5-5` or `claude-sonnet-5`, and Opus users can pick `claude-opus-5-6`, `claude-opus-5-5` or `claude-opus-5`. Each of them supports structured outputs, which ties the response to the JSON schema in the request.